**Q: Registered an `activate_skill` tool for Agent Skills. What do I tell the model?**

With dedicated tool activation, where your agent registers a tool that takes a skill name and returns the skill's content, a brief instruction block beside the skill catalog is enough. It tells the model that when a task matches a skill's description, it should call the activation tool with that skill's name to load the full instructions:

```
The following skills provide specialized instructions for specific tasks.
When a task matches a skill's description, call the activate_skill tool
with the skill's name to load its full instructions.
```

The name `activate_skill` is an example, so use whatever your tool is called. Keep the block concise, since the loaded skill supplies the detailed instructions.